**Q: Am I right that safety actually figured in Braintrust's choice of model, according to its own people?**

Yes. Emma Teng, Head of AI and Data at the recruiting platform Braintrust, said in Anthropic's case study that "Claude's ethical AI and safety-first design made it more attractive than other models." Her comparison followed an evaluation of several large language models, after which Braintrust selected Claude. Ethical AI capabilities were one of three stated reasons for the choice, together with performance and integration with Braintrust's tech stack. The comment is Teng's own assessment as a Braintrust executive.